**Q: Some Claude Managed Agents Java snippets use `ofGitHubRepository` and others skip it. When is the wrapper needed?**

It depends on whether you add one repository directly or assemble a list. `.addResource(...)` on `SessionCreateParams.builder()` takes a `BetaManagedAgentsGitHubRepositoryResourceParams` as it is. When you collect several repositories for a session into a list, each element is wrapped with `SessionCreateParams.Resource.ofGitHubRepository(...)`.

```java
var repo = BetaManagedAgentsGitHubRepositoryResourceParams.builder()
    .url("https://github.com/org/docs")
    .mountPath("/workspace/docs")
    .authorizationToken("ghp_your_github_token")
    .build();

// Direct: no wrapper
var builder = SessionCreateParams.builder().addResource(repo);

// List: wrap each element
var resources = List.of(SessionCreateParams.Resource.ofGitHubRepository(repo));
```

Both forms describe a GitHub repository mounted as a session resource in the beta API of the Anthropic Java SDK.